**`CLAUDE_CODE_DISABLE_SHIP`**

`CLAUDE_CODE_DISABLE_SHIP` is an environment variable that turns off Claude Code's `/ship` and `/steward` commands, which work on getting a pull request ready to merge. Set it to `1`. For an organization, an administrator can place it under `env` in managed settings. It's an alternative to setting the `ship-local` and `steward` keys to `"off"` under `skillOverrides`.